**Shutting off a whole host that a Claude Tag allow entry covered (Python SDK)**

Converting an existing allow entry so that it refuses every port, method, and path on its hosts takes one call in the Python SDK. A switch between allow and block must send all three of those match fields, and here each is `None`. The method is `client.beta.organization.claude_tag.bundles.domains.update`, part of the Claude Tag API beta for Claude Enterprise organizations:

```python
client = anthropic.Anthropic()

domain = client.beta.organization.claude_tag.bundles.domains.update(
    "apr_01Tk7mWb4XcQ9dF2yLs8Vn3e",
    bundle_id="capp_011CZkZjLP1cWxj5EtMmdgbq",
    match={"ports": None, "methods": None, "path_patterns": None},
    action={"type": "block"},
)

print(domain.action.type)
```

It returns the updated entry, so reading `domain.action.type` confirms the change.